**Narrowing where Claude looks in Slack**

Theo administers Slack for an events agency where every client has its own public channel. When staff ask Claude a question there, he wants it to search only the channels it has been invited into, so that the search covers the projects it is working on.

The Claude Code 2.1.283 release added an admin setting to Claude Tag called "Channels Claude can search". It limits Claude's Slack search to public channels that Claude has been added to.

The setting can be applied at three levels: per organization, per workspace or per channel. Theo can set it once for the whole organization, apply it to a single workspace, or set it for an individual channel.